**Q: I can't find any place to add connectors for Claude Tag. Where is it, and do I need special rights?**

Check two things. First, adding Claude Tag connectors and bundles requires either the **Owner** role or the **Claude Tag Admin** permission in your Claude organization. (A connector is Claude's own credential for one of your tools, and a bundle holds credentials and has a setting for where it applies.)

Second, both are managed in **Organization settings > Claude Tag**, at https://claude.ai/admin-settings/claude-tag, under **Claude's access**. That area appears once the **Enable Claude Tag in Slack** switch is on. If you hold the right role or permission and still don't see **Claude's access**, look at whether the switch is off.